Calling `httpx2.alias_httpx()` is one of two ways to move an application onto `httpx2`, the `httpx` fork used by the `anthropic` Python SDK 1.x; the other is editing imports file by file. The alias is the better pick in two situations. In the first, the application shares clients, transports or exception types between the SDK and its other `httpx` code. In the second, it depends on tooling that patches `httpx` itself, such as tracing or APM instrumentation and HTTP mocking. Libraries do not get this option, and the call must precede any import of `httpx` or `httpcore`.